Two chores land on Rafael's desk at a music-streaming company on the same morning. One issuer entry in the company's workload identity setup with Anthropic needs editing, and an older one should be retired.

Both jobs use `POST` in Anthropic's beta Organization API. Update Federation Issuer posts to the issuer's own path:

```
POST /v1/organizations/federation_issuers/{federation_issuer_id}
```

Archive Federation Issuer posts to that path with `/archive` added:

```
POST /v1/organizations/federation_issuers/{federation_issuer_id}/archive
```

Rafael fills in `federation_issuer_id` with the first issuer's ID for the update and the older issuer's ID for the archive. His Admin API key isn't accepted for either call. Each requires an OAuth access token with the `org:admin` scope, obtained from `ant auth login --scope org:admin` or from a workload identity federation rule.